**Worked example: reopening a long conversation over SSH**

Priya is on the Max plan, has no mods installed, and edits code on a remote machine through a VS Code SSH window. She has updated to Claude Code 2.1.334, released December 1, 2026, and uses the new look of Claude Code in VS Code.

She opened a long conversation from the previous week. The release improved how fast long conversations finished loading in remote windows, meaning SSH, WSL and containers. Her setup met both stated conditions: a Pro or Max plan, and no mods installed. A colleague with a mod installed, or on a different plan, fell outside what the release described.

Next she wanted an older model and did not see it among the first entries. In 2.1.334 the lists in the new look began folding older models under "More models", so she expanded that entry. In the same way, the claude.ai connectors that she had never connected were folded behind a single row.

She sent a prompt and the reply took a while. The working line, the indicator shown while a turn is in progress, displayed the elapsed time and said that Claude was thinking. Under this release the line could also have said that Claude Code was starting, that a slow Stop hook was running, or that the server was overloaded or silent.

The folded lists and the working line were improvements to the new look. The faster loading was tied to the plan, the remote window and the absence of mods.